An organization whose self-hosted environment has an Agent Proxy key that is neither revoked nor expired gains an extra option on the Claude Tag custom connector form. One such environment is enough. The option is visible to people with permission to manage the whole organization, at the moment they add a credential to a bundle or replace the secret of a bundle credential. It takes the form of a checkbox labeled **Use secret references from your self-hosted agent proxy**.